A developer who builds internal tools wants to check the formal rules for packaging instructions and scripts for an AI agent. She remembers that Anthropic's GitHub repository anthropics/skills has a spec folder, so she opens spec/agent-skills-spec.md expecting the full document.

The Agent Skills specification is no longer in that file. Under the heading "Agent Skills Spec" she finds a single line: "The spec is now located at <https://agentskills.io/specification>". That address is where she needs to go to read it.

The repository's README points the same way. It says that anthropics/skills contains Anthropic's implementation of skills for Claude, which are folders of instructions, scripts, and resources that Claude loads dynamically to improve performance on specialized tasks. For information about the Agent Skills standard, the README directs readers to agentskills.io. She replaces her bookmark to the GitHub file with https://agentskills.io/specification.